**Claude Desktop 4.16336.0 and the default SSH client on Windows**

Claude Desktop 4.16336.0 is the version from which a Windows device uses its OpenSSH client by default for new hosts in SSH remote sessions. The default covers new hosts only: a host that the device already connects to stays on Claude Desktop's built-in SSH client. Versions before 4.16336.0 behave differently and default to the built-in client for every host, new or existing.